**Backlog tickets for a Claude car insurance chatbot in Python**

Epic: build the support chatbot from Anthropic's "Customer support agent" use-case guide. It uses Claude to answer product questions, stay on topic and generate quotes through tool use, and car insurance is its running example.

*Ticket 1: development environment.* Confirm that the machine runs Python 3.10 or later, then install the three packages:

```bash
pip install anthropic streamlit python-dotenv
```

Done when the packages install and a Claude API key is set as the `ANTHROPIC_API_KEY` environment variable.

*Ticket 2: product information.* As a driver with a new electric car, I want to learn what coverage exists. The chatbot should describe electric vehicle coverage, answer questions about insurance needs unique to electric vehicles, handle follow-ups about the quote or insurance details, and offer source links when appropriate. Dependency: Claude can provide coverage information only if that information is in its context. Check whether this calls for a RAG (retrieval-augmented generation) integration, which might be necessary.

*Ticket 3: conversation management.* The chat stays on car insurance, and off-topic questions are redirected to relevant subjects.

*Ticket 4: quote generation.* As a shopper, I want a price without leaving the chat. This ticket relies on tool use: Claude sends a request to use the quote generation API tool and then receives the tool's response. There are four acceptance criteria, one per step:

1. Claude asks appropriate questions to determine quote eligibility.
2. Later questions adapt to what the customer has already answered.
3. The collected information is submitted to the quote generation API.
4. The quote that comes back is presented to the customer.